The Books Sync reference in payroll-prep, a skill in Anthropic's small-business plugin, sets a firm rule on timing: "Sync after the run is submitted, never before." Syncing here means posting the payroll to the books as a journal entry. The reason given is that the proposed run and the run that actually happened differ any time the owner edited a line at the last step. Posting the proposal would create a journal entry that will not reconcile to the bank.